`MessageCreateParams.Builder` and `Tool.builder()` in the Claude Java SDK each have a `.cacheControl(...)` method for prompt caching. Both accept a `CacheControlEphemeral`, the same cache control type that is attached to `TextBlockParam` blocks. On `MessageCreateParams.Builder` the setting sits at the top level of the request, while on `Tool.builder()` it belongs to a tool definition.

```java
MessageCreateParams params = MessageCreateParams.builder()
    .model("claude-opus-5-6")
    .maxTokens(16000L)
    .cacheControl(CacheControlEphemeral.builder().build())
    .addUserMessage("Hello")
    .build();
```